In a multi-step tool-use loop, what to do next can depend on what the last tool returned. An agent might look up a product record, examine the returned data, and only then move on. The Claude API has a capability that allows Claude to reason over each tool result at these points between calls, before proceeding. Its name is interleaved thinking, and it applies when thinking is used alongside tools.